`type`, `organization_id`, `evaluated_at`, `comments_status` and `controls` make up the outer level of a Security posture response from Claude Platform's Compliance API. `type` is fixed at `security_posture`. `organization_id` repeats the UUID of the organization that was read. `evaluated_at` is an RFC 3339 time in UTC marking when every control was evaluated. `comments_status` reports whether the comments saved with attestations were read. `controls` is an array of control objects and always contains at least one.